**I have a list of binder sequences but no structures loaded yet. My guess is that Binder Gauntlet's bundled script can still give me the basic profile, and the structural parts come separately. Is that right?**

That is right. In the Binder Gauntlet skill from Anthropic's `anthropics/life-sciences` repository, `scripts/sequence_profile.py` produces the sequence-only developability items as one table. The table covers motif counts and positions, pI (isoelectric point) and net charge, hydrophobic and charged windows, candidate protease sites, A280 and cysteines. Solvent exposure, interface membership and everything else that depends on structure are computed apart from the script, following the methods in the skill's developability checks reference, and they need the designed or re-predicted complex model.